To contain risk, a radio broadcaster's developer put the new upload-inspection code in its own module, expecting that bugs there could affect nothing but uploads. The module timed out all afternoon, and then prompts stopped being inspected too.

Inference hooks (for Claude Enterprise organizations only) sends three kinds of frame to an AI security server: prompt, tool call and file. All three feed a single circuit breaker, the mechanism that stops enforcement after sustained webhook failures such as timeouts and non-200 responses. A failure on any kind counts toward it, which is how failing file frames can shut off every check, those on prompts and tool calls included. The upload module needs to return timely HTTP 200 verdicts as reliably as the rest. The prompt sent by **Test connection** is the exception: it does not count toward the breaker, so failed connection tests cannot trip it.